For someone looking for structured credit insights and analytics inside Claude, the Claude marketplace on claude.com has a listing with exactly that tagline. The entry comes from Morningstar and can be added through its "Add to Claude" option. Its name is Morningstar Credit Analytics, and it appears at claude.com/marketplace/plugins/morningstar-credit-analytics.